# Runbook review: retrying a Docker Compose upgrade of self-hosted Claude Managed Agents

A teammate proposed this runbook for failures while preparing a new release of self-hosted Claude Managed Agents on Docker Compose:

```text
1. If any preparation command fails, rerun all of them.
2. If Compose complains about CMA_PG_USER, add it to .env.
3. For logs, run: docker compose logs cma-server
```

**Comment on step 1.** The preparation commands overwrite the new `.env` and `compose.config.yaml` on every run. Add an instruction to save edits to those two files first and to retry in the same terminal. The step also has to branch on which command failed:

* After a `tar` error, fix the cause and rerun every command.
* After a `keep-names.sh` or `cp` error, do what the error says, then rerun only those two commands from the old Compose directory. A full rerun extracts the archive again, erasing any fix made to the new `docker-compose.yml`. Database or volume names go into the old `.env` only if the error asks for them.

**Comment on step 2.** Please remove this. The message `required variable CMA_PG_USER is missing a value` appears because `.env` lacks the database and volume names that `keep-names.sh` records. The remedy is to run that script again. Supplying just that one variable, or a wrong volume name, makes the stack start with an empty database.

**Comment on step 3.** This leaves out the migration log, which covers the database schema change that runs before the servers start. The server log covers only what follows. Print both from the directory that contains `docker-compose.yml`:

```bash
docker compose logs migrate cma-server
```